**Answering an event in a Claude Code mod**

Answering an event means that a mod's hook, its handler function, returns a result of its own and never calls `next`, the next handler. This short-circuits the chain of handlers: later mods don't run, and Claude Code's own behavior doesn't run either. The result shape differs from event to event, and the type declarations list each one. For `tool.call`, a JavaScript hook can answer with a `deny` text:

```javascript
on('tool.call', { tool: 'Bash' }, async () => {
  return { deny: 'Bash is turned off in this project. Use the file tools.' }
})
```